**`Transport` (Python Agent SDK)**

`Transport` is the Python Agent SDK's abstract base class for custom transport implementations. Subclassing it lets an application communicate with the Claude process over a channel of its own, such as a remote connection in place of a local subprocess. It is a low-level internal API: the interface may change in future releases, and a custom implementation has to be updated to match whenever that happens.

```python
from claude_agent_sdk import Transport
```